An inbound HTTPS `POST` from Anthropic, carrying a conversation transcript and arriving before Claude has processed the prompt, is the signature traffic of one Claude Enterprise feature. The organization doesn't start this exchange. Its AI security server, the service that it or its security vendor runs to evaluate requests, answers the call with a verdict of allow or deny, and a denied request never reaches the model. This pattern, in which Anthropic contacts your server inline, is how Inference hooks work.